# Worked Example: Routing the commerce-agents Shopping Agent Through a Gateway

A team runs an in-house gateway in front of the Anthropic API and wants the `ShoppingAgent` from anthropics/commerce-agents to use it. The gateway qualifies only if it serves `/v1/messages` with SSE streaming.

**Route one: environment variables.** The `client` argument of `ShoppingAgent` and `MerchantAgent` is optional. Left without one, an agent constructs `AsyncAnthropic`, which reads `ANTHROPIC_API_KEY`, `ANTHROPIC_AUTH_TOKEN` and `ANTHROPIC_BASE_URL` from the environment. The team can export the last two, and the repository's example APIs then point at the gateway.

**Route two: an explicit client.** The same destination can be written in code:

```python
from pathlib import Path

from anthropic import AsyncAnthropic
from shopping_agent_runtime import ShoppingAgent

common = dict(backend=your_backend, skills_dir=Path("shopping-agent/skills"))

agent = ShoppingAgent(
    **common,
    client=AsyncAnthropic(base_url="https://llm-gateway.internal.example", auth_token="your-token"),
)
```

**The alias.** Suppose the gateway exposes `claude-sonnet-5-5` under an alias, and the team puts that alias in the config's `model` field. A `model` with no Claude id in it, whether a gateway alias or a Bedrock profile ARN, counts as an earlier model, and earlier models get a different turn loop from the 5.5 models. The team therefore sets `underlying_model` to `claude-sonnet-5-5`. For a merchant agent, `analysis_model` is read from its own id.

**The header.** Later the team enables `clear_tool_results_above_tokens`, the field that has the server clear old tool results in long sessions. Requests that carry it pass `context-management-2025-06-27` through the SDK's `betas` parameter, which turns into the `anthropic-beta` header. The gateway has to let that header through. On the Bedrock Invoke API the name would appear in the body's `anthropic_beta` list as well.